**`modernLogLevel` in the MCP Inspector**

`modernLogLevel` controls a server's default log opt-in for modern connections, those on MCP's 2026-07-28 revision, where the client asks for logs per request. The MCP Inspector's per-server default is `debug`, the most verbose level, since the Inspector is a debugging tool. To opt a server back out of logs by default, set this on it:

```
modernLogLevel: "off"
```